Three developers message Priyanka, who administers her company's GitHub organization, to say that their coding assistant can't get at the company's repositories. She asks them to paste the exact wording.

A GitHub organization's security controls can block Claude, and Claude Code names the control in its message:

- `Your GitHub organization has an IP allowlist that is blocking Claude` refers to the list of permitted network addresses.
- `Your GitHub organization requires single sign-on` refers to the organization's sign-in requirement.
- `Your GitHub organization's identity provider (Microsoft Entra ID) has a Conditional Access policy that is blocking Claude` refers to a policy in Microsoft Entra ID.

All three developers paste the first message, so Priyanka turns to the organization's IP allowlist. The third message would have sent her to the Conditional Access policies in Microsoft Entra ID. The same messages apply in the Claude Code CLI, the Desktop app and cloud sessions.